**Q: We never moved off `web_fetch_20250910`. Someone mentioned that web fetch is excluded from some ZDR types by default. Does that hit us?**

That default exclusion is not about your version. It covers `web_fetch_20260209` and later versions of Claude's web fetch tool, which are not eligible for Legacy ZDR or EFS ZDR by default because they use dynamic filtering, where Claude runs code to filter fetched content. The basic `web_fetch_20250910` has no dynamic filtering.

The tool's zero data retention (ZDR) status is "Eligible", though restrictions apply to Covered Models, so check whether your model is one of them. Website publishers might also retain request data under their own policies. If you upgrade later, `"allowed_callers": ["direct"]` on the tool turns dynamic filtering off.